**"The check can't run right now" in Claude Tag**

"The check can't run right now. Try again later, or skip the check and record why." is a console message on Claude Tag's **Federated agent access** page, shown while an admin connects a gateway. It means Anthropic couldn't produce the test tokens that the connection check uses. The fault lies on Anthropic's side, not with the organization's gateway. The first remedy is to wait a few minutes and then click **Run check and connect** again.